**Mobile app restriction and content that is already open**

The Mobile app restriction setting on Team and Enterprise plans doesn't immediately stop everything on screen. Claude Code and Cowork screens that are already open can keep updating. Most stop within an hour, but on some older app versions an open Claude Code session has no time limit. With the Block unmanaged apps option, some web content inside Claude for iOS, such as artifacts, may still open. On older Claude for iOS versions, files and images already on screen may still open.